**Checklist: an agent that acts through a remote MCP server**

Suppose a team runs a remote MCP server for its task board and wants an agent that works on the board for them. The list below covers the setup in the Claude Console's agent builder for Claude Managed Agents. The builder is in beta on every model, and Managed Agents is in beta on the Claude API and Claude Platform on AWS.

- [ ] **A supported model is selected.** This team chooses among Opus, Sonnet and Haiku, although Fable and Mythos models are supported too. The Haiku options are `claude-haiku-5-5` and `claude-haiku-4-5-20251001`. Sonnet offers `claude-sonnet-5-6`, `claude-sonnet-5-5`, `claude-sonnet-5` and `claude-sonnet-4-6`. For Opus there are `claude-opus-5-6`, `claude-opus-5-5`, `claude-opus-5`, `claude-opus-4-8`, `claude-opus-4-7`, `claude-opus-4-6` and `claude-opus-4-5-20251101`.
- [ ] **The server is added.** A remote server is entered by its URL in the MCP servers field.
- [ ] **The agent is authenticated.** Authentication belongs to the same field and lets the agent take action on the developer's behalf.
- [ ] **Tools are chosen.** In the Tools field, MCP tools and the pre-built agent toolset both extend the agent's capabilities.
- [ ] **A test session has been run.** Console's inline session runner shows whether the system prompt and the tool selection behave as expected.
- [ ] **The API request is captured.** Console shows the API request that matches the configuration as it is being edited. The final version can be copied straight into the team's code.